Intercom Analysis, the skill in the Intercom plugin for Claude Code that retrieves support conversations and reports on patterns, is used by asking about Intercom data in natural language. The skill triggers automatically on such requests. The plugin's Claude marketplace listing gives two example prompts: "What are the top support themes this week?" and "Search Intercom for conversations about billing errors."